"Show me why this is real," says Yuki, a senior developer who refuses to touch a payment module because of a one-line alert. She wants the reasoning, the exact code, and a route to a fix.

Findings in Claude Security, in beta for users on Claude Enterprise plans, explain themselves in five fields. "What Claude found" describes the issue and why it matters, and can include a diagram of the attack path. "How to fix" gives guidance on resolving it. "Evidence" lists the files and line ranges Claude cites, grouped by repository, with the branch and commit that were scanned. "How the attack works" describes how an attacker would reach and exploit the issue. "Why Claude believes it" holds Claude's assessment of the exploit scenario, its preconditions, and the impact. Yuki can check that assessment against the lines cited in Evidence.